**LiveTranscriptionClient (Zoom Video SDK for Web)**

`LiveTranscriptionClient` handles live transcription and captions in the Zoom Video SDK for Web. Its four methods, listed in the Zoom plugin's API reference, start transcription, stop it, turn captions on or off, and set the spoken language. Three transcription events accompany it: `caption-message` delivers a `LiveTranscriptionMessage` when a caption is received, `caption-status` delivers `{autoCaption, lang?, ...}`, and `caption-enable` delivers a `boolean`.

```
startLiveTranscription()        → ExecutedResult
stopLiveTranscription()         → ExecutedResult
enableReceivingCaption(enable)  → ExecutedResult
setSpokenLanguage(language)     → ExecutedResult
```